Cost per solved task is the measure to use when comparing an older Claude model with a newer one on the Claude Platform. Cost per token misleads across versions, because the same text costs about 30% more tokens on Claude 4.7 and later models. A per-token comparison therefore makes those newer models look more expensive by construction.